**Q: I build on one of the official MCP SDKs. If the transports people change something, do the SDK maintainers just have to work it out afterward?**

They aren't meant to. Among the success criteria of the Model Context Protocol (MCP) Transports Working Group is that any transport change affecting the official SDKs is coordinated with the SDK Working Group and comes with clear implementation guidance. The official SDKs implement transport changes, so the two groups coordinate on feasibility, reference implementations and rollout sequencing. That criterion is about transport changes that touch official SDKs. SDK APIs and implementation details unrelated to transports fall outside the Transports Working Group's scope.